A `stop_reason` of `budget_reached` changes which requests an idle Claude Managed Agents session accepts. The value appears on the session's `session.status_idle` event when the session has paused at its budget. From then on, further `user.message` events return a 400 and do not wake the agent. Work resumes only after the session's budget is changed or removed.